An estimator closes her laptop on Friday with a request half finished and waiting on the buyer. She will open a fresh conversation next week and does not want to explain the job again.

The `rfq-to-quote` skill in the Claude for Manufacturing plugin saves each pause so that a new session can resume it. It saves the intake form, the structured record of the request, on the Open work page, with `open_questions` kept word for word as sent. It sets `paused_at_step` and `waiting_on`, writes the inquiry's line to the page's `## Open inquiries` block, and names the page and the file on it.

On resume, the skill has Claude bring in the page, read the line, open the form from it and continue at `paused_at_step`. The inquiry is never started over.